**Q: I'm new to running Claude for Government for my office. If I link one of our groups to a seat tier that's nearly full, will anything tell me there isn't room for everyone?**

You'll get a warning. Linking a group to a seat tier is called mapping, and it's done on the **Group mappings** page. Release 2026.12.02.1 added a warning there that appears when you map a group to a seat tier with fewer free seats than the group has members. The comparison uses free seats, not the tier's total. For example, mapping a group of 40 members to a tier with 25 free seats brings up the warning, even if the tier holds many more seats overall.